To check whether ERP rules on Tres Finance cover an organization's transactions, three signals matter: `no_account_matched` errors, clearing account net balances and the `COA Mapping Rule` distribution. They are read from an export made after the rules are applied, while an earlier export, made before any rules are designed, shows the current state. Both exports are of the presync report, which the TRES Finance plugin's `tres-erp-rule-suggestions` skill treats as ground truth and directs Claude to use for validation.